Priya manages a small landscape architecture studio and sits in six or seven meetings a week. She already keeps her meeting notes in a notepad app, but she does her writing and planning in Claude, and she is tired of copying passages from one window into the other.

Her notepad app is Granola, and it has a plugin in the Claude Marketplace at claude.com/marketplace/plugins/granola. The listing describes Granola as "the AI notepad for meetings, now in Claude." Once the plugin is added, she can ask Claude about her notes, transcripts and meeting context directly.

To set it up, she opens that listing and selects "Add to Claude," which opens in a new tab. Transcripts and full meeting history need a Granola Business or Enterprise plan, so her plan decides how much Claude can draw on.